To cut down on false positives and noise, Claude Security does not show a finding as soon as a scan turns it up. Claude first takes a critical look at its own work, and the finding is surfaced only after that review. Every finding passes through this check, which is known as multi-stage verification. Users on Enterprise plans can access Claude Security as a beta.